**`mcp_server_url` and `secret_name` as unique keys**

In a Claude Managed Agents (beta) vault, `mcp_server_url` is the key of an MCP credential and `secret_name` is the key of an environment-variable credential. Each must be unique among the active credentials in that vault. Creating a second active credential with the same key, such as another `NOTION_API_KEY` as `secret_name`, returns a 409.